The footer of a food bank's PDF spending report says "data through" followed by the time the script ran. The request names a start date ten days back and no end date, and the treasurer finds the last day suspiciously low.

When a cost or usage request to the Claude Enterprise Analytics API omits `ending_at`, it defaults to the earlier of the current time and 31 days after `starting_at`. Here that is the current time, which can lie past `data_refreshed_at`, the timestamp included in cost and usage responses. Data after that timestamp is incomplete, and earlier data might be too.

The footer should print `data_refreshed_at` in place of the run time and call the figures provisional. For a start date more than 31 days back, the default stops short of today. These report endpoints are legacy and remain supported; new integrations should use the Usage and Cost Analytics API.